`anthropic::http::body` is the log target of the Anthropic Rust SDK (the `anthropic` crate, public beta) that records request bodies, and response bodies that are not streamed, at the `trace` level. Known secret fields of JSON are redacted. Prompts and personal data are not redacted, so they appear in this output. The following filter switches the target off and logs everything else:

```text
info,anthropic=trace,anthropic::http::body=off
```